**The security approval dialog and direct telemetry endpoints**

The security approval dialog is a Claude Code prompt in which a developer approves certain managed settings. It appears when an administrator adds or changes a direct-export telemetry endpoint, the `OTEL_EXPORTER_OTLP_ENDPOINT` value naming a collector, in a Claude apps gateway managed policy. In an interactive session, Claude Code applies the endpoint only after that developer approves it. Direct export itself needs Claude Code v2.1.265 or later on the developer's machine.